Workload Identity Federation in the Anthropic SDK fetches the identity token anew whenever a new Anthropic access token is needed. Where it fetches from depends on how an Idira Secure Workload Access (SWA) workload is configured. In the file-based setup, the SDK rereads the file named by `ANTHROPIC_IDENTITY_TOKEN_FILE`, which spiffe-helper replaces before the JWT-SVID (SWA's short-lived JWT) inside it expires. In the token provider setup, the SDK calls the provider again, that is, the function that fetches a JWT-SVID from the SWA Agent.